Hana, a freelance data analyst, uses Claude Code over a direct Anthropic API connection and has telemetry switched off. She works in auto mode, one of Claude Code's permission modes, and after an upgrade she wonders which classifier auto mode uses in her setup and whether she has a say in it.

Claude Code 2.1.282 changed auto mode to use the server-side classifier by default when two conditions hold: the connection goes directly to the Anthropic API, and telemetry is off. Both are true for Hana, so the server-side classifier is her default. To opt out, she sets the variable `CLAUDE_CODE_AUTO_MODE_SERVER` to `0`:

```bash
CLAUDE_CODE_AUTO_MODE_SERVER=0
```

If she leaves it unset, the 2.1.282 default applies.